Whenever a request fails, a concert-ticket chatbot on Claude Opus 5.5 removes a few reasoning blocks in memory and tries again. The retry succeeds, yet later turns, rebuilt from the database or passed through another retry, carry a different set of blocks.

Strip-and-retry without a record is a known cause of chain-check failures under preserved thinking on the Claude API. Each `thinking` block's `signature` records the thinking block before it, so a set that comes back with a middle block missing or out of order is reported as `predecessor_missing` or `predecessor_reordered`.

If the chatbot is forced to strip, two properties are required. The strip must be deterministic, so that the same history always loses the same blocks, and it must be recorded with the conversation, so that every later request replays it identically. The blocks that remain must be a contiguous window, cut from the front or the back.